**Four steps to hand an ongoing job to Claude Tag**

Handing an ongoing job to Claude Tag takes four steps:

1. Create or pick a channel where the work will live and where both you and Claude post.
2. Connect what Claude needs to read.
3. Tell Claude the goal, what it owns, and which decisions to check with you on.
4. Correct Claude as it goes.